Family-tree charts vanish now and then in a genealogy service. On short jobs Claude delivers them. On long jobs that get paused and resumed, the charts made before the pause are gone.

The service uses a custom Agent Skill (an uploaded folder of instructions and scripts that runs through the code execution tool) in the Claude Messages API. Its resume request, sent after `stop_reason` comes back as `pause_turn`, lists the Skill but no container ID. Such a request runs in a new container, so files the Skill made earlier in the turn are lost. The fix in the Python SDK is to send the ID back in the same `container` object as the Skills:

```python
messages.append({"role": "assistant", "content": response.content})
response = client.messages.create(
    model="claude-opus-5-6",
    max_tokens=4096,
    container={
        "id": response.container.id,
        "skills": [{"type": "custom", "skill_id": "skill_01AbCdEfGhIjKlMnOpQrStUv", "version": "latest"}],
    },
    messages=messages,
    tools=[{"type": "code_execution_20250825", "name": "code_execution"}],
)
```